Scrolling a terminal full of raw event data is how one developer checks whether a public library's cataloging assistant ran the right shell command. She has started writing a small formatter to make the output readable.

The formatter is unnecessary during local development. The assistant runs on Claude Managed Agents, where each session (a stateful interaction with an agent) has a live trace view in the Anthropic Console. Logging its URL right after creation gives her a link to click, and tool calls and messages stream in there in real time. In TypeScript:

```ts
const session = await client.beta.sessions.create({
  agent: agent.id,
  environment_id: environmentId,
});
console.log(
  `https://platform.claude.com/workspaces/${workspace}/agents/sessions/${session.id}`,
);
```

Python code does the same with `print`. The `workspace` variable may be `default` only when the API key belongs to the organization's Default workspace. Otherwise it holds that workspace's ID.